`Write|Edit|NotebookEdit` is a multi-tool matcher for Claude Agent SDK hooks. A matcher is the pattern the SDK tests against an event's target, such as the tool name. This one is a pipe-separated exact list, and it triggers the hook for the Write, Edit and NotebookEdit file modification tools, so a single callback serves all three. In Python, where `file_security_hook` is a callback you define:

```python
options = ClaudeAgentOptions(
    hooks={
        "PreToolUse": [
            HookMatcher(matcher="Write|Edit|NotebookEdit", hooks=[file_security_hook]),
        ]
    }
)
```